**Q: I changed my Claude app to cut its output length, and the output-tokens column didn't budge. Should I log that as "change had no effect" and move on?**

Check the eval runner first. In the claude-api skill's `/claude-api hillclimb` loop, a column that fails to move the way the round's change predicts counts as a runner bug, not a result.

The same verdict applies to these symptoms:

- a cost of `$0.00`
- a latency of `0.0s`
- `usage` or `latency_s` missing from the rows, since those fields sit behind the cost and latency figures

Open the round's `results.jsonl` and see whether the rows carry those fields. Until the runner problem is sorted out, the row says nothing reliable about your change.